**Worked example: replaying logs to choose a task timeout for Claude API work**

A team runs a multi-call Claude task that drafts travel itineraries and wants a task timeout. A timeout is a stop, a limit enforced outside the model that the model cannot see. The application's own code must enforce it, as it must a cap on calls per task. Of the three stops, only `max_tokens` is enforced by the API, and it covers one response.

Before writing the timer, the team replays 1,000 recorded tasks against three candidates. The figures are invented for illustration.

| Timeout | Tasks it would have ended | Of those, answered correctly |
|---|---|---|
| 30 s | 140 | 118 |
| 60 s | 22 | 9 |
| 120 s | 6 | 0 |

Both columns matter. At 30 seconds the timeout cuts into healthy work and discards 118 correct answers, because a stop that fires costs an answer. At 60 seconds it still discards 9. At 120 seconds it sits above what the healthy tasks needed, so the team takes that value forward.

Two checks follow. First, the team runs its eval, the scored task set. It plans to show the model the elapsed time alongside the timeout, and pressure to finish can reduce quality, so the eval has to cover both lost answers and rushed ones.

Second, it chooses the right yardstick. A timeout that touches 6 tasks in 1,000 will barely register at p50 or p90. Its purpose is to bound the slowest tasks, which the levers for typical latency leave open, so the team judges it on the worst-case duration.